**My bucket isn't selectable when I create an Enterprise Frontier Safeguards workspace**

*Added a bucket, went to create an EFS workspace in the Claude Console, can't pick the bucket. What did I miss?*

Look first at whether the bucket passed **Test setup**. With Enterprise Frontier Safeguards (EFS, in beta on Claude Platform), a bucket becomes usable by workspaces only after that test passes. This applies to customer-owned storage, meaning a bucket you own, on either provider you can set it up with: Amazon S3 or Google Cloud Storage. Each provider has its own setup steps.

If the test did pass and the bucket still can't be chosen, get in touch with your Anthropic account team. Do the same if the Claude Console starts creating the workspace and never finishes.